# The parts of a Claude API request

In the Anthropic TypeScript SDK, a request to the Claude API is made through one function, `messages.create`. The caller supplies three things.

The first is `model`, which selects the Claude model that will handle the request, such as `"claude-sonnet-5"`. The second is `max_tokens`, an upper limit on the length of the response. The third is `messages`, the conversation itself.

The conversation is written as a list of objects. Each object has a `role`, which is either `user` or `assistant`, and a `content`. The layout is similar to a conversation you would have with Claude elsewhere. The smallest request has a single user message (`client` is an instance made with `new Anthropic()`):

```typescript
const msg = await client.messages.create({
  model: "claude-sonnet-5",
  max_tokens: 2048,
  messages: [{ role: "user", content: "Hello, Claude" }],
});
```

A request can also carry a system prompt, a piece of text that shapes Claude's persona and behavior. It goes in its own top-level parameter named `system`, at the same level as `model`, `max_tokens` and `messages`:

```typescript
const response = await client.messages.create({
  model: "claude-sonnet-5",
  max_tokens: 2048,
  system: "You are a terse senior code reviewer. Give feedback in one paragraph.",
  messages: [
    { role: "user", content: "Review this code:\nfunction add(a, b) { return a - b; }" },
  ],
});
```

The two requests share the same three core fields. The basic call has no `system` line. The second call uses it to ask for a brief senior reviewer and a one-paragraph answer, while the user message holds the material to be reviewed.